A design lead at a bracket manufacturer has heard that some skills in the Claude for Manufacturing plugin run as linked chains. She wants to know where the one that batch-generates CAD variants belongs, and what picks up its work afterward.

That skill is `design-space-explore`, and it is not part of a named chain. It does feed one other skill directly: `trade-study-report`. The first skill is the producer. It generates variants in Autodesk Fusion and writes a manifest, a table with one row per variant. The second is the consumer, which takes that manifest in. The relationship is the same one `breakdown-diagnosis` has with `daily-production-report` in Chain 4.

The handoff matters because `design-space-explore` runs no analysis and decides nothing about the trade study. An analysis tool or a person evaluates the variants, and `trade-study-report` and the engineer own what happens next.